**Decision guide: finding deployments by state in `anthropic_beta_deployments`**

The `anthropic_beta_deployments` data source of the Anthropic Terraform provider lists Claude Managed Agents deployments. The right query depends on which state you are looking for.

*You want only paused deployments.* Use `status = "paused"`. Each result has a `paused_reason` attribute that explains the pause. It is non-null exactly when the deployment's `status` is `paused`, and null otherwise.

*You want everything that is not archived.* Omit both `status` and `include_archived`. Leaving out `status` returns active and paused deployments together, and `include_archived` defaults to false, which excludes archived ones.

*You want archived deployments too.* Set `include_archived` to true and leave `status` out, since the two arguments cannot be combined:

```hcl
data "anthropic_beta_deployments" "with_archived" {
  include_archived = true
}
```

To pick out the archived entries in that result, read `archived_at`. The computed `status` of a deployment has only two values, `active` and `paused`, and an archived deployment reports `active` with `archived_at` set. For a deployment that is not archived, `archived_at` is null.

*You want to know whether a deployment runs on a timetable.* No argument filters on this, so inspect the `schedule` attribute of each entry in the `items` list. It holds a recurring cron schedule, and its presence enables scheduled execution. A null `schedule` marks a manual-only deployment. On the cron variant, the attribute also includes computed timestamps for the next fire times and for the last run.